Capacity planning for a language-learning app sits in one spreadsheet: live tutoring calls on one tab, and a new bulk lesson-generation job left off entirely. The developer assumed that work done by hosted agents draws on a separate pool.

It shares the same one. The bulk job is a workflow run in Claude Managed Agents (dynamic workflows, beta), where a program the agent wrote runs many agents in session threads. Model requests from those threads count toward the organization's Messages API rate limits for the model each thread uses, along with its other traffic. If tutoring and the run's threads use the same model, they consume the same limits.

He adds the job to the spreadsheet model by model, remembering that up to 64 threads can work at once (a number the API doesn't guarantee). Then he either leaves room for a run in those limits or requests higher limits.